List Eligibility Lists is a beta endpoint of the Claude API, reached with `GET /v1/user_profiles/eligibility_lists`. It returns the versions of one eligibility list, the list that the `policy` query parameter names, and it orders them newest first. Access is restricted: only platforms that Anthropic has approved for this can call it.

```bash
curl -G https://api.anthropic.com/v1/user_profiles/eligibility_lists \
    -H 'anthropic-version: 2026-10-21' \
    -H 'anthropic-beta: platform-efs-attestation-2026-11-05' \
    -H "Authorization: Bearer $ANTHROPIC_API_KEY" \
    -d 'policy=policy'
```